**Our buttons are all uppercase and bold. What typography does "Continue with Claude" actually call for?**

Weight 500 in the system's sans-serif font, with no case change and no added letter spacing. The font is fixed, so your house style doesn't carry over. The button CSS uses the stack `ui-sans-serif, system-ui, -apple-system, "Segoe UI", Roboto, "Helvetica Neue", Arial, sans-serif`, plus `letter-spacing: normal` and `text-transform: none`. It also keeps one text color and no underline across link states:

```css
.claude-button,
.claude-button:link,
.claude-button:visited,
.claude-button:hover,
.claude-button:focus,
.claude-button:active {
  color: var(--claude-button-text);
  text-decoration: none;
}
```

The Linked billing button has the same typography. Both are part of Claude Platform OAuth, a prerelease Beta Service that can change and might not be suitable for production.